**Artifacts in Claude**

An artifact in Claude is the work product itself. It is made in the conversation and opens beside the chat. Several kinds of artifact come with their own editors, including Claude Design, Claude Slides and Claude Docs. Anything else becomes an interactive artifact, such as a planner, a calculator or a small tool that Claude builds for use right there. On an Enterprise plan, an organization Owner chooses which kinds are on.